A clinical teaching fellow worries that automated onboarding means students scrolling past paragraphs of text without absorbing them. The `ramp` skill in the legal-clinic plugin of Anthropic's claude-for-legal repository gives Claude a direct instruction for its tour of the clinic: "Don't lecture — check understanding."

In practice, Claude is told to put questions to the student. The skill's example reads: "So if a client comes in with an eviction notice but also mentions they're undocumented, what do you do?"

The expected answer has two parts. Both issues get noted in intake. The immigration question may then need a referral or a flag to the professor, and which applies depends on the clinic's scope. The fellow can expect questions of this kind in Part 1 of the walkthrough, which students start with `/legal-clinic:ramp`.